**Finding the pull request a session opened**

To jump from a Claude Code background session to its pull request or merge request, look at the far right of its row in agent view, the research-preview screen started by `claude agents`. The link appears there as a number with a prefix: `#N` for a pull request, `!N` for a merge request on GitLab. Don't read it as part of the status indicator; the state icon is a different element, at the row's start.